An administrative assistant has been told to gather contact details for the people in charge of a new trial before the protocol goes out, and he does not know whose details or how many. Section 10.1.5, "Key Roles and Study Governance", of the FDA/NIH clinical protocol template answers both questions. The template is the file `FDA-Clinical-Protocol-Template.md` in the clinical-trial-protocol skill of Anthropic's anthropics/healthcare repository.

It calls for the name and contact information of two people: the Principal Investigator and the Medical Monitor. The template lays them out side by side in two columns, with the same entries for each: name, degree and title; institution name; address; phone number; and email. The assistant collects those five lines for each of the two roles, and the writer replaces the italic placeholders with them.